A teacher requesting a math lesson should not see a rundown of lookup results in chat; the only trace is a single line in the draft reading back the standard. The lookups happen ahead of drafting and draw on a set of seven available tools: `find_standard_statement`, `find_standards_progression_from_standard`, `find_misconceptions_for_standard`, `find_learning_components_from_standard`, `list_standards_for_mathematical_practice`, `find_curriculum_lessons` and `find_materials_for_lesson`. All belong to the Learning Commons Knowledge Graph, and the rules come from the mathematics sequence of the `k12-lesson-plan-creation` skill in anthropics/k12-teacher-skills.